`cited_text` is the field in a Claude API citation that contains the exact text being cited. It appears in `char_location` citations, which come from plain text documents, and in `page_location` citations, which come from PDF documents. In both citation types, the contents of this field are not counted toward output tokens.